Two analysts sit side by side, both using Claude Desktop on a third-party platform (3P) with Unified Claude on. One sends a message from the home screen and gets a task, the kind of conversation where Claude has more tools. The other does the same and gets a plain chat. They ask the help desk why.

The technician checks the app version and the device, because earlier versions of Claude Desktop start a chat instead of a task in two cases:

* Before Claude Desktop 20.3155.0, on a device where the app finds that Claude's virtual machine can't run.
* Before Claude Desktop 20.10192.0, on a Windows device with the legacy `.exe` install.

The second analyst's Windows laptop turns out to have the legacy `.exe` install with a version older than 20.10192.0, which explains the chat.